**Keeping token usage predictable in an organization**

Holding Claude usage within budget without starving high-value work takes more than a single setting. An admin can cap spending, restrict who reaches which surface through role-based access controls, teach users how their work consumes tokens, match the model and effort level to the task, and check what the money spent actually yields. These five measures are the key consumption levers available to admins on the Claude Enterprise plan.